Priya runs operations at a logistics firm. To answer one question about a shipping exception, she searches Slack, then opens Microsoft 365, then pastes what she finds into a notes file. She wants one place to ask the question once.

Enterprise search in Claude fits this need. It is a pre-configured project called "Ask Your Org" that appears in the Claude sidebar and is built for searching across an organization's knowledge sources, including Slack, Microsoft 365 and more, from a single workspace. Anthropic maintains its system prompt so that the searches are effective. The feature is available to users on Claude for Work, which means the Team and Enterprise plans. Once an Owner has finished the initial setup and Priya has authenticated with the connected apps, she can open the project and type her question there.